# Two questions behind every Claude API request

A request made with a Developer API key, the secret you create in the Claude Console to call Claude, has to settle two things: which key authenticates it, and which workspace it runs in.

**Which key.** The Claude SDK and the CLI look for the key in the environment variable `ANTHROPIC_API_KEY`. With that variable set, the Python SDK needs no key argument:

```python
client = Anthropic()  # reads ANTHROPIC_API_KEY
```

Code that sends HTTP directly places the key in a header itself. Two headers can carry it: `Authorization`, where the key follows the word `Bearer`, and the legacy `x-api-key`. Pick one per request and don't send both. A Messages request in the Bearer style begins with these lines:

```http
POST /v1/messages
Authorization: Bearer YOUR_API_KEY
anthropic-version: 2026-10-21
content-type: application/json
```

**Which workspace.** The answer follows from the key's scope. A personal or service account key is scoped either to one workspace or to the organization.

A key scoped to one workspace already settles the question, so the four lines above are enough. The `anthropic-workspace-id` header is optional for such a key, and a request that includes it has to give the ID of that key's own workspace.

A key scoped to the organization works in several workspaces, so the four lines are incomplete. Every Claude API request made with it adds `anthropic-workspace-id` with the ID of the workspace to use.

The workspace header belongs to Claude API requests only. The Admin API, which manages an organization, refuses `anthropic-workspace-id`, so its requests go out without the header.